**Q: The `id` from `events/subscribe` ended up in our logs. Is that a leaked credential?**

No. In SEP-3415, the MCP Events Extension proposal created 2026-10-05, the webhook subscription `id` is a routing handle and not a capability. It MAY be logged, no method accepts it as input, and knowing it authorizes nothing, even when it belongs to another tenant.

The server computes it deterministically over the subscription key `(principal, delivery.url, name, arguments)`, for example as a truncated SHA-256 of the key's canonical serialization. It returns the value in the subscribe response and sends it with every delivery:

```
X-MCP-Subscription-Id: sub_a3f1c8e2b0d49f7e
```

Your receiver uses that header to route deliveries and to select the correct signing secret before it parses the body.